`inference_geo` takes one of two values, `"us"` or `"global"`, and fixes the geography that serves a Managed Agents (beta) agent's model requests. It is written in the `model` config object next to `id`. The field works on agent create, and it is also applied when it appears in a per-session `model` override inside an `agent_with_overrides` object.

```python
model={"id": "claude-opus-5-6", "inference_geo": "us"}
model={"id": "claude-opus-5-6", "inference_geo": "global"}
```